Roughly 2 calls per contact can show whether a Common Room workflow reached someone before a named opportunity existed. Claude reads the contact's history starting from the opportunity's created date minus the agreed lookback (the `since` value) and picks the first `succeeded` entry that predates creation and matches the customer's `sourced_actions` definition. Research activity is not visible this way; only workflow sends and segment changes are. A trial on a single contact that returns "Contact actions are not enabled" ends the step. The tool is `list_action_logs`, used in path B of the Common Room plugin's roi-attribution skill.